**Q: I'm an epidemiologist and I like to check figures before I use them. As I understand it, when I ask Claude for a trend through PopHIVE, the calculation happens on the server side and I get a way to trace it. Correct?**

Yes, according to the listing for PopHIVE, the Claude marketplace plugin that provides Yale School of Public Health surveillance data for the US. The listing says that every level, trend, rank and correlation is computed server-side. Each result also comes with full provenance, meaning a record of where it originated, along with caveats and a deep link to the matching chart on pophive.org. That link lets you open the corresponding chart and compare it with the figure you were given.